**One helper function for user messages and system messages, or separate builders?** *Just starting with Claude Managed Agents and trying to keep my wrapper small.*

One helper covers both. In the Managed Agents beta, the SendEvents request body is a JSON object containing an `events` array, and `user.message` and `system.message` events both travel in it. The `type` value is what distinguishes them. A minimal user message looks like this:

```json
{
  "events": [
    { "type": "user.message", "content": [{ "type": "text", "text": "Hello" }] }
  ]
}
```

Let your helper accept the type as an argument and pass `"system.message"` when you want to append system-level context. Be aware that `system.message` works only on supporting models. Claude Opus 4.8 accepts it, for example, and Claude Sonnet 5 does not.